A customer role called `anthropic-efs-deployer` would be locked out of an Enterprise Frontier Safeguards (EFS) bucket on Amazon S3, even though it lives in the account that owns the bucket. The policy written by the Terraform setup denies `s3:*` to all `anthropic-efs-*` roles, sparing only those that have no path, are in the bucket's AWS account, and match `anthropic-efs-<role_digest>-*` (the digest being this setup's 20 characters). The fix is a name and path free of `anthropic-efs-`, which matters for the role running Terraform too. The denials come from `OnlyThisStacksAnthropicRoles` and `NoAnthropicRoleUnderAPath`.